On Olu's dashboard, one web developer's laptop shows ten times more blocked Claude Code edits than any other. Olu, the tooling administrator, is about to ask what that developer is doing wrong.

The number can mislead. It comes from `num_blocking` in the `claude_code.hook_execution_complete` event, which Claude Code sends to the organization's OpenTelemetry collector. Two limits apply to hooks delivered from the Enterprise Admin Console on Claude Code 2.1.336 or later.

First, the event counts every hook for that event together, including the developer's own hooks unless Olu sets `allowManagedHooksOnly`. Second, `num_blocking` also counts a hook that didn't run: with `onFailure` set to `block`, a missing program or a timeout blocks the tool call. The console delivers the setting but doesn't install the program, so Olu checks whether the laptop has it.